**`region` and `base_url` on a `mantle` upstream**

`region` is required on a Claude apps gateway `mantle` upstream, which sends inference to Amazon Bedrock's Mantle endpoint. From the AWS region, the gateway builds the endpoint `https://bedrock-mantle.<region>.api.aws/anthropic`. `base_url` is optional and replaces the derived address, and its value must keep the `/anthropic` path at the end. The provider needs Claude Code v2.1.283 or later on every replica.

```yaml
upstreams:
  - provider: mantle
    region: us-east-1
    models: [claude-opus-4-7, claude-haiku-4-5]
    auth: {}
```